Nadia and her co-founder have argued for a week about which Claude model and which prompt should power their recipe-tagging feature. Each has tried a few inputs by hand and come away with the opposite impression. Neither has anything firmer than a hunch.

An eval, a test of model output run on their own data, would let them compare the options. Claude Academy's course "Introduction to evals" teaches how to build a small eval on your own data in order to choose a Claude model and prompt from evidence. It is short: 4 lessons and 1 quiz, 1 hour in all. Nadia can find it on the "All resources" page at academy.claude.com/all, follow it using the company's real recipes as the data, and bring the results to the next discussion.